Fear of the terminal was the obstacle when Cyera first extended Claude Code beyond engineering. Non-technical employees were afraid to run commands or connect to Snowflake through an API, since these things were all new to them. The person who led that effort and described the problem as one of education was Joe Tustin, Principal Technologist for Applied AI at Cyera, where Claude Code had until then been used by R&D.